**Paying less for lengthy Claude API responses**

When the visible text of replies is where the money goes, begin by showing the model an example of the shape you want back. For cases that can finish early, define a sentinel string and register it as a stop sequence. Behind both of these belongs a ceiling on output length that serves only as a safety net, and that ceiling is `max_tokens`.